After asking Claude for Manufacturing for a cost-basis sheet, an estimator goes looking for it in the shared company folders and finds nothing. She wants to know where the plugin filed it.

The plugin did not file it anywhere. Its artifact style guide starts from the fact that Microsoft 365 is read-only by default, so every deliverable is produced in the conversation and the user places it themselves. An artifact, the page a skill builds, is something the user opens, reads, and then saves or forwards. It is never something the plugin filed away on the user's behalf. The estimator should open the sheet in the conversation and save or forward it herself.

The guide makes one exception: the two live dashboards, Operations and the Quality Register.